JavaScript signatures in a Zoom React Native integration can change when the wrapper is updated, and the versions of the underlying native SDKs move separately from it. The partner-built Zoom plugin in anthropics/knowledge-work-plugins states the caution in its React Native Meeting SDK architecture notes: "Wrapper updates can change JS signatures while native SDK versions evolve independently." The native SDKs in question are MobileRTC (iOS) and ZoomSDK (Android), and the wrapper is `@zoom/meetingsdk-react-native`.